A legal operations specialist takes over support for her department's tools and wants to know where the list of proposed rules and the name of the responsible person are kept. In Anthropic's claude-for-legal repository, the `comments` skill of the regulatory-legal plugin loads its context from two files:

```
~/.claude/plugins/config/claude-for-legal/regulatory-legal/comment-tracker.yaml
~/.claude/plugins/config/claude-for-legal/regulatory-legal/CLAUDE.md
```

The first, `comment-tracker.yaml`, holds all tracked NPRMs (notices of proposed rulemaking) and their status. The second, the plugin's `CLAUDE.md`, supplies the default comment decision owner. If a proposed rule seems to be missing or shows an unexpected status, the tracker file is the one she should inspect. If she wants to know who owns comment decisions by default, the answer is in `CLAUDE.md`.